**Q: I added `anthropic_family_tier` and `supports_1m` to our gateway's `/v1/models` output, and Claude Desktop ignores them. Our `inferenceModels` list has full IDs throughout. Shouldn't the app merge the two?**

Not in that setup. When every `inferenceModels` entry is a full model ID, Claude Desktop on third-party (3P) skips the `/v1/models` call, unless `modelDiscoveryEnabled` is `true`. With the call skipped, the optional response fields have no effect: `anthropic_family_tier`, `is_family_default`, `display_name`, `description`, `supports_1m` and `max_input_tokens`. Put the information on the `inferenceModels` entries instead, using their own fields, such as `anthropicFamilyTier` for the Claude tier and `supports1m` for the 1M-token context window.